`partner-built/zoom-plugin/skills/rest-api/references/scim2.md` is a file in Anthropic's knowledge-work-plugins GitHub repository. It belongs to the Zoom Plugin, a Claude plugin for planning, building and debugging Zoom integrations, and serves as that plugin's endpoint inventory for the Zoom SCIM2 API. The file describes itself as authoritative and as a mirror of the official Zoom API Hub OpenAPI document for SCIM2. Its HTTP methods and paths are generated from the `paths` object of that OpenAPI document.